**Q: As I read it, the Daily brief schedule stays paused after setup so I can test first. True? And how do I test and then switch it on?**

True. Setup for the Daily brief quickstart in anthropics/claude-quickstarts leaves the scheduled deployment paused. To try it, run `scripts/run.sh`, which starts a run immediately and waits for it. The script prints three things: the agent's last message, any source it could not read, and the run record the agent wrote. Once a run looks right, turn the schedule on with the `ant` CLI, passing the deployment ID that setup printed, which begins with `depl_`:

```bash
ant beta:deployments unpause --deployment-id <the depl_ id setup printed>
```